**Q: I'm fairly new to this. We reach Claude through a cloud provider instead of calling Anthropic directly. Who can tell us whether Claude Opus 5.6 can run there with zero data retention?**

Start with your account team, and ask whether you can use Claude Opus 5.6 with zero data retention on that provider. If the provider is Amazon Bedrock, you have a second route, because AWS can confirm your eligibility too.

The default is retention: use Claude Opus 5.6 with 30-day retention unless Anthropic has confirmed that you're eligible. Claude Opus 5.6 is a Covered Model, and the 30-day requirement for Covered Models applies wherever they are offered. On Amazon Bedrock and Google Cloud's Agent Platform, the retained data stays inside your cloud provider's environment.